Listing digests in SEP-2640, the Model Context Protocol (MCP) Skills Extension (created 2026-04-23, status Final), are the per-file `digest` values in a skill's entry, and they are not a security boundary. They are unsigned and come from the same server as the content, so they confirm only that the listing and what was fetched are consistent. They cannot establish trust in the content, defend against the server itself, or detect an intermediary that rewrites listing and content together. Digest verification defends an approval after it is granted but cannot show the content was trustworthy when approved.